# Worked example: two developers update Claude Code

Mara and Teo are on a Team plan. Both update Claude Code to v2.1.283 and run `claude` in a terminal with no flags.

**Mara has no `defaultMode` in any settings file.** The built-in default applies. From v2.1.283, that default is `auto` for terminal and VS Code extension sessions. On earlier versions it was `auto` only for Pro, Max, Ultra, or Team plans in sessions that fetch feature flags, and `default` (Manual mode) for the rest. If this is the first time the built-in default has started one of Mara's sessions in auto mode, a notice appears at the top of the session and is not repeated. In the VS Code extension, she would instead see it on the new-conversation screen until dismissing it.

**Teo's `~/.claude/settings.json` sets `permissions.defaultMode` to Manual:**

```text
"defaultMode": "default"
```

No other settings file sets the key, so his sessions go on starting in Manual. Claude Code asks him once whether to change the setting to auto mode. That question goes to Pro, Max, Ultra, and Team plans, and to sessions that don't fetch feature flags, in either the terminal or the VS Code extension. Teo declines, and his setting is left untouched.

**Later, Teo wants one hands-off session.** He passes the flag:

```bash
claude --permission-mode auto
```

A classifier model now reviews actions in his place. This works provided that his model is supported and his organization hasn't turned auto mode off. He needs no isolation for it, though running in a sandbox or container would add defense in depth.